To iterate quickly and keep coordination cost low in a large organization, Anthropic recommends one small central team that owns the system prompt and end-to-end quality and checks each new tool and eval before release. That ownership goes with other discipline Anthropic asks for: careful prompt management, descriptions that make skills and tools trigger at the right moments, and deliberate treatment of memory, note-taking and context windows. Anthropic sets out these requirements for the single agent loop design in "Building agents: When to fold subagents into your main agent loop."